After a Claude Code conversation has been compacted, getting skills back takes sending Claude the complete list of skills again. The slash command that does so is `/reload-skills`. Its wording was updated on October 14, 2026, in version 2.1.299, to state that the whole skill list gets re-sent to Claude.